**Confirming storage after a server comes up**

To learn whether a freshly started self-hosted Claude Managed Agents server can use the storage configured for the Files API (preview), look in the server logs, since each server tests its store at startup and records the outcome there. On Kubernetes, run `kubectl -n cma-server logs -l anthropic.com/role=server --tail=-1 | grep 'file store'`. The Docker Compose equivalent is `docker compose logs cma-server | grep 'file store'`. In both cases the phrase to search for is `file store`.